**We changed models mid-conversation on the Claude API and our cache hits fell. Could thinking blocks be involved?**

They could. A thinking block, the record of reasoning from an earlier response, can be dropped from the context after a model switch. Editing the conversation history can have the same effect. The preserved thinking rules define when each kind of drop occurs.

Losing a block has a specific effect on the prompt cache. Cached tools and the system prompt survive the drop, but the message cache misses starting at the removed block and continuing through everything after it. The result is identical when you remove a block deliberately with thinking block clearing: tools and system prompt stay cached, and messages miss from that block onward.